Porting session-creation code from a Java client to a Go client changes one name in Claude Managed Agents: the option for async tools is `asyncTools` in Java (and in PHP) but `AsyncTools` in Go (and in C#). Both map to the request field `async_tools`, which a developer sets when creating the session. Managed Agents is a beta product, and its beta header is `managed-agents-2026-04-01`.